**Converting anthropic_workspace to anthropic_beta_workspace**

*Need to switch an existing workspace to the `anthropic_beta_workspace` resource type. Before I try it: will a `moved` block handle this?*

It won't. In the Anthropic Terraform provider, a `moved` block changes a resource's address, but it can't change the resource's type. Going from `anthropic_workspace` to `anthropic_beta_workspace` is a type change, so the plan would stop with this error:

```
Unable to Move Resource State
```

This conversion has its own procedure. Open the `anthropic_beta_workspace` reference page on the Terraform Registry, at https://registry.terraform.io/providers/anthropics/anthropic/latest/docs/resources/beta_workspace, and follow the steps there. Save `moved` blocks for refactors in which the type stays the same.